The Zoom plugin is a partner-built Claude plugin for planning, building and debugging Zoom integrations, kept at `partner-built/zoom-plugin` in Anthropic's knowledge-work-plugins GitHub repository. Its `rest-api` skill includes a concept page titled "Rate Limiting Strategy", which sets out Zoom API rate limits by account plan and endpoint category and describes strategies for handling them in production. The page states that Zoom's limits apply per account, so all users and all apps on an account draw from one shared allowance.